**One entry for Notion should be enough in an agent definition, shouldn't it? Field monitor seems to mention it twice.**

Both mentions are needed, and they do different things. The Field monitor quickstart for Claude Managed Agents reaches Notion through an MCP (Model Context Protocol) server, set up with two linked entries in the frontmatter of `agent.md`:

```yaml
mcp_servers:
  - name: notion
    type: url
    url: https://mcp.notion.com/mcp
tools:
  - type: agent_toolset_20260401
  - type: mcp_toolset
    mcp_server_name: notion
```

The entry under `mcp_servers` describes the server: a name, the `url` type and its address. The `mcp_toolset` entry under `tools` adds that server's toolset to the agent. What links them is the word `notion`, which appears as `name` in the first entry and as `mcp_server_name` in the second.